For a Rust application that reaches Claude through Microsoft Foundry, Anthropic's Rust SDK (in beta) has a dedicated platform client. Getting it takes two steps: turn on the platform's Cargo feature, which is an opt-in part of the `anthropic` crate, then import the platform's module from `anthropic::platforms`. For Microsoft's platform, the module and the feature are both called `foundry`, so step one is:

```bash
cargo add anthropic --features foundry
```